Over several years, different administrators at a manufacturing company have added exceptions to the rules that govern inspection of encrypted web traffic. A security analyst who has just joined wants to see which rules inspect, which ones skip inspection, and how risky the exceptions are.

The company's rules are SSL inspection rules in ZIA, Zscaler's internet access product, and the Zscaler plugin for Claude has a slash command that audits them:

```
/audit-ssl
```

The command does three things. It lists rules by action, and the actions are `INSPECT`, `DO_NOT_INSPECT`, `DO_NOT_DECRYPT`, and `BLOCK`. It identifies bypasses. It also assesses risk. The listing by action shows the analyst how the rules divide up, while the bypass identification and risk assessment address his concern about the accumulated exceptions.